Apps from personal life, and not only tools for work, can be linked to Claude. Anthropic announced this extension of Claude connectors in the Claude changelog, putting the count of newly connectable apps at fifteen. A connector is what lets a user attach a service such as Instacart or Spotify to Claude. The announcement carries the headline "Fifteen everyday apps now connect to Claude."